**The `model` parameter of `POST /v1/dreams`**

`model` selects the model that runs a dream, the Claude API's beta job for reorganizing a memory store from past sessions. The dream uses it for all of its work. The value is either a model ID string or an object with `id` (1 to 256 characters) and an optional `speed`. Although the schema lists `"fast"`, dreams accept only `"standard"`, which is also the default. The response always returns `model` as an object, even when the request sent a plain ID.

```json
"model": {"id": "YOUR_MODEL_ID", "speed": "standard"}
```

`YOUR_MODEL_ID` stands for a model that dreams support.